Claude Cowork is presented by Anthropic for recurring close work and for reading back sales call notes. Pointed at a folder of regional exports and budget files, Claude returns a working spreadsheet with variances flagged and a note on what didn't reconcile. Given a quarter of call notes, it writes a memo covering where every open deal stands, what the customer said was blocking it and which objections keep coming up, each quoted from the note it came from.